Claude Opus 5.5 bills input at $4 and output at $20 per million tokens, in USD, and thinking (reasoning before the answer) counts as output. For one example request on the Claude API:

| Part | Tokens | Billed as | Cost in USD |
| --- | --- | --- | --- |
| Prompt | 2,000 | Input | $0.008 |
| Thinking | 3,000 | Output | $0.06 |
| Answer | 500 | Output | $0.01 |

The thinking line is the biggest of the three.